**Connecting GitHub from the terminal: use the Claude Code prompt**

To link GitHub to Claude Code cloud sessions from a terminal, you enter the setup command at Claude Code's own prompt. The shell is the wrong place for it, because it runs only inside the Claude Code CLI. The order is to launch `claude` in the shell, wait for the Claude Code prompt, and enter this:

```text
/web-setup
```